An IT helpdesk tool running on Claude Fable 5.2 (`claude-fable-5-2`) sometimes leaves a technician with no answer because the request was declined on policy grounds. Its Go developer assumed another model would step in, and is now sketching a retry loop of his own.

Refusal fallbacks cover this, and they are opt-in. Without them, a request that Claude Fable 5.2 refuses simply stops. With server-side fallbacks enabled, the fallback model re-serves the policy decline inside the same call, so the helpdesk needs no second request.

In the Anthropic Go SDK, opting in means calling `client.Beta.Messages.New` with the `Fallbacks` parameter and the `anthropic.AnthropicBetaServerSideFallback2026_07_01` beta. Including both by default is the recommended practice for `claude-fable-5-2` code. The server-side form is documented only for the Claude API and Claude Models on Google Cloud (Anthropic managed).